**Q: Three asks from management for Claude in Office: no file attachments, no thumbs feedback, and an off switch for the whole thing. Possible?**

Each one has a slug in the `disabled_features` configuration key of the Claude for M365 add-ins:

- `file.upload` blocks attaching files to the conversation.
- `thumbs` blocks response feedback, meaning the thumbs up and thumbs down and the follow-up prompt.
- `addin.access` is the kill switch: with it set, the add-in refuses to run.

Set the first two now and add `addin.access` only when you want the add-in stopped. A comma-separated manifest parameter applies the list to the whole organization, and a manifest change needs a higher `<Version>` number before redeploying. Returning the key from a bootstrap endpoint as a JSON array lets you vary the list per user.